**Q: My understanding is that if allotropy throws an error on my file, instrument-data-to-allotrope just stops and I get nothing. True?**

Not according to the skill's instructions. The instrument-data-to-allotrope skill, in the bio-research plugin of Anthropic's knowledge-work-plugins repository, prefers native parsing with the allotropy library when producing Allotrope Simple Model (ASM) output. If that parsing fails, it tells Claude to take four steps:

1. Log the error for debugging.
2. Fall back to the flexible parser.
3. Report the reduced metadata completeness to the user.
4. Suggest exporting a different format from the instrument.

The flexible parser produces a simplified ASM structure without full traceability, so the fallback result is less complete than a native conversion.